Where the project ID comes from distinguishes the two Python clients for Claude on Google Cloud. On Claude Models on Google Cloud (Google managed), you pass it in, as in this global endpoint example:

```python
from anthropic import AnthropicVertex

client = AnthropicVertex(project_id="MY_PROJECT_ID", region="global")
```

On Claude Models on Google Cloud (Anthropic managed), you set the project and workspace ID as environment variables and the client picks them up. Its class is `AnthropicGoogleCloud`:

```python
from anthropic import AnthropicGoogleCloud

client = AnthropicGoogleCloud()
```